Before writing any code, the developer of a meal-kit company's spending report has to ask an administrator for access, and the request form wants to know exactly what kind of credential he needs. The company builds its menu assistant in a Claude Console organization.

For the Usage and Cost Analytics API (beta), the credential depends on the organization type. A Claude Console organization authenticates in either of these ways:

- with a Console Admin API key, or
- with another Admin API credential, such as an access token with the `org:admin` scope.

He can ask for whichever suits the report. With the SDK or the `ant` CLI, a key goes in the `ANTHROPIC_API_KEY` environment variable. An access token goes in `ANTHROPIC_AUTH_TOKEN`, with `ANTHROPIC_API_KEY` unset. The `read:analytics` key that Claude Enterprise organizations use is the credential for that other organization type.